**Reporting that nothing was wrong**

*We cleared a Safety Case. Our form always sends a category, so do I pass the one Anthropic suspected along with the all-clear?*

Leave it off. In the Safety Cases API (beta), `determination` is required and states your finding for the Safety Case as a whole. It takes one of two values, and the value decides what happens to `policy_categories`:

- `violation` must come with `policy_categories`, the categories you confirmed.
- `no_violation` either omits `policy_categories` or sends it as an empty list.

In the Python SDK, your all-clear looks like this:

```python
import os
import anthropic

client = anthropic.Anthropic(api_key=os.environ["ANTHROPIC_ADMIN_KEY"])

case = client.beta.compliance.review.cases.respond(
    "rvc_01Hq3Zt8KpWv5NcR2yLbXs7D",
    determination="no_violation",
    policy_categories=[],
)
```

Sending it closes the Safety Case permanently.